**From Disconnect to Plans: The Stages of Sourcegraph's Feedback Work with Claude**

Anthropic's Claude Enterprise case study on Sourcegraph, a code intelligence company, can be followed in stages through the statements of Justin Dorfman, its Open Source Community Manager.

**The starting problem.** Dorfman said Sourcegraph's community and its product team had been disconnected. The company needed to listen to customers in order to reduce churn, the loss of existing customers, and to increase retention. He regarded those customers as crucial for gauging how developers use AI, knowledge that informs Sourcegraph's enterprise offerings.

**Claude in the workflows.** One thing Sourcegraph created using Claude was a competitor sentiment dashboard. It tracks user sentiment and compares it across competitors.

**What changed for teams.** Dorfman described the effect directly: "With Claude, we can condense data down to make sure we’re not missing anything. It gives our teams a high-level view while still allowing us to link directly to specific feedback sources." He added that this "makes our work more strategic and enables our teams to create higher impact work."

**What was planned next.** Sourcegraph planned wider integration of Claude for Work across teams and workflows. It also sought to explore new AI capabilities and to strengthen its partnership with Anthropic. Dorfman named a model version when looking ahead: "we look forward to pushing the limits of Claude 3.5 Sonnet to deliver high-value action items for our product team. This will improve the chat-oriented programming experience for Sourcegraph customers."